**On Compose I just hand the container my AWS variables. Why can't I find where to do that in the Kubernetes chart for self-hosted Claude Managed Agents?**

Passing each credential variable and file to the server is the Docker Compose approach. The Kubernetes server chart for self-hosted Claude Managed Agents does not pass any AWS, Google Cloud, or Azure variables, so the credential has to come from your cloud's workload identity.

Create a service account that carries your cloud's workload identity annotation; the chart's `values.yaml` names that annotation. Then set `server.serviceAccountName` to the service account's name. Clusters on Azure Kubernetes Service need one more value: `server.azureWorkloadIdentity` set to `true`.